**Safari, private windows and cookie blocking with Claude in web Office**

Safari retains an embedded site's storage only until the browser quits, which means a user of Office on the web will likely lose the Claude for M365 sign-in each time Safari closes. A private browsing window has a similar effect, with the sign-in likely gone once that window is closed. Where third-party cookies or site data are blocked by a browser setting or policy, the add-in is likely unable to save the sign-in in the first place.